**`input_tokens` in `BetaMessageTokensCount`**

`BetaMessageTokensCount` is the object returned by the Claude API's beta `POST /v1/messages/count_tokens` endpoint, which counts a Message's tokens without creating the Message. Its `input_tokens` field is a number giving the total tokens across three parts of the request: the list of messages, the system prompt, and the tools. A successful (200) response looks like this:

```json
{
  "context_management": {
    "original_input_tokens": 0
  },
  "input_tokens": 2095
}
```